**We're a Claude Enterprise customer. I looked for our parent organization in Claude Console to generate an Admin API key for `/v1/organizations/cost_report` and it isn't there. What am I missing?**

That absence is expected. Claude Enterprise parent organizations do not appear in Claude Console, and they carry no Admin API keys. The endpoint you named belongs to the legacy Usage and Cost API, which is not available to Claude Enterprise (claude.ai) organizations anyway. Use an Analytics API key with the Usage and Cost Analytics API, which is in beta. For an Enterprise parent organization, the Analytics API key is the only path to usage and cost data.